Export in Claude Design turns a prototype into files in three ways. A single artboard, meaning one screen on the canvas, can be exported as a PNG, a PDF or an HTML (.zip) file. The whole prototype can be exported as one web page (HTML) from Share > Export. All of the artboards can also go into one PDF. Export is the route for people who can't open a shared link.